**Walkthrough: From Study Visit to Database**

The NIH/FDA clinical trial protocol template in Anthropic's anthropics/healthcare repository (part of the clinical-trial-protocol skill) supplies example text for Section 10.1.9.1. That text is a guide to be customized. Read in order, it traces how a trial observation reaches the database.

**At the visit.** Clinical trial staff at the site collect the data, supervised by the site investigator. They record it on hardcopy study visit worksheets, which are provided as source document worksheets for each enrolled participant. In the template's terms, source data are all information and original records of clinical findings, observations or other trial activities necessary to reconstruct and evaluate the trial. Data initially recorded in electronic form are called electronic source data.

**On the page.** All source documents should be filled in neatly and legibly so that the data can be interpreted accurately.

**At entry.** Clinical data are entered directly from source documents. Clinical data, including adverse events (AEs), concomitant medications and expected adverse reactions data, go along with clinical laboratory data into a 21 CFR Part 11-compliant data capture system that the Data Coordinating Center provides. The protocol writer fills in `<specify name of data capture system>` and `<specify Data Coordinating Center>`. Values in the electronic case report form (eCRF) that derive from source documents should be consistent with what those documents record.

**Inside the system.** Password protection is included, along with internal quality checks such as automatic range checks. These checks identify data that appear inconsistent, incomplete or inaccurate.

**Throughout.** Responsibility for ensuring that reported data are accurate, complete, legible and timely rests with the investigator.